**Does Benchling's Notebook Check take over from the person who reviews experiment write-ups?**

It doesn't. Notebook Check, one of Benchling's assistants powered by Claude, automates the initial review of scientific documentation. It identifies errors and missing data before human reviewers see the material, so people still review afterward. Anthropic's case study on Benchling credits the feature with improving data quality and experiment reproducibility. It also reported that over 100 organizations used Notebook Check to speed up reviews while catching mistakes that might otherwise go unnoticed.